**Getting the reserve workbook and last year's memo to Claude**

Two files are required context for the reserve review that Claude Academy describes: the reserve workbook and the filing memo from the prior year. A user can hand them over directly by dragging both in. When the files sit in a valuation folder, the alternative is to grant Claude access to that folder, which is done in the Claude desktop app.